During release week, Aisha sticks a paper note on her monitor that says "code freeze". She would prefer the reminder right where she types to Claude Code, and only while it applies.

The band fits this. It's a strip directly above the prompt input that a mod, a Claude Code plugin with JavaScript hooks, can fill. On Claude Code v2.1.323 or later, each mod that draws there gets its own row, and the rows stack from the top in the order mods run. Earlier releases shared one drawing among all mods.

Her `ui.render` hook filters on `{ component: 'AbovePrompt' }`. It returns a tree of elements to draw the row, or `next(e)` to draw nothing:

```javascript
let freeze = true

export function register(on) {
  on('ui.render', { component: 'AbovePrompt' }, async ($, e, next) => {
    if (!freeze) return next(e)
    const { Text } = $.ui.resolve(e)
    return Text({ children: ['Code freeze this week'] })
  })
}
```